**Case note: how ABC Legal accounts for the cost of its agents**

ABC Legal, a U.S.-based legal document delivery company, measures both what its AI costs and what each agent returns, according to Anthropic's August 17, 2026 customer story on Claude Managed Agents.

On the cost side, the company tracks every dollar of AI spend, broken out by vendor, tool, team and use case. It deliberately pushes spend toward vertical, operational tools and agents, where return is measurable, while keeping horizontal chat and ideation usage broad and costs in check.

On the value side, every Managed Agent reports its own value, in hours and dollars, to a data warehouse on each run. The company's metric is an efficiency ratio: the value an agent delivers set against what it costs to run.

That ratio changes over an agent's life in the shape of a J-curve. Agents often start underwater while they are new and running larger models. They flip positive as the team writes evals, moves to cheaper and faster models, and trims tokens.

Model changes are simple to make in this setup, because swapping one is a one-line change. Every push also creates a new agent version with optimistic locking, and rollback is trivial. The company's defaults are Claude Sonnet for most agents, Claude Haiku for tasks that are high volume and fast, and Claude Opus when deeper reasoning justifies the cost.

Total spend climbed as the fleet went live through spring 2026. It started falling in July while usage kept growing, which the story attributes to this efficiency work.